A developer who decides to keep an example MCP App server in Claude Desktop after a first try should pin its version. For the Map example, that means writing the package name in `claude_desktop_config.json` with a version attached:

```json
"args": ["-y", "@modelcontextprotocol/server-map@2.0.1", "--stdio"]
```

The reason is the command behind the example entries: they start their servers with `npx`, which retrieves whichever version was most recently published on every run.